**`ccr_session_id` as the join label**

`ccr_session_id` is the label to join on when combining a session's Claude Code metrics with the metrics of a self-hosted runner (public beta on Team and Enterprise plans). Avoid `session_id` for this: on port 9464, the Prometheus endpoint of the session's child process, that label holds Claude Code's own `session.id`, which matches no runner series, so a join on it returns nothing. If your Claude Code metrics have no `ccr_session_id` label, check that `OTEL_METRICS_INCLUDE_SESSION_ID` isn't set to `false`.